**`Authorization` header in the Get RBAC Group example**

The `Authorization` header carries the credential in the example request for the Claude API's Get RBAC Group endpoint. Its value is the word `Bearer` followed by the API key, which the example reads from the environment variable `ANTHROPIC_API_KEY`:

```bash
-H "Authorization: Bearer $ANTHROPIC_API_KEY"
```

The API key therefore travels as a bearer token. Get RBAC Group, `GET /v1/organizations/rbac_groups/{rbac_group_id}`, retrieves an RBAC (role-based access control) Group by ID and is available to Claude Enterprise organizations only.